A marina operator's berth-reservation server is an MCP server reached from Claude Enterprise through an MCP tunnel. Its developer has just rerouted the tunnel stack through the network's HTTP forward proxy and wonders whether reading a log is enough or whether something must be tried for real.

Verification has two stages. First, search the log of the tunnel client, the stack component that connects to Anthropic, for two phrases. On Docker Compose, run this in the deployment directory:

```bash
docker compose logs tunnel-client | grep -E "relay authenticated|at capacity"
```

The `relay authenticated` lines show that Anthropic accepted the connect token and should list the route names. No `at capacity` line should appear. Helm installs search the pods' `tunnel-client` logs for the same phrases and also expect `2/2` under `READY`. Output that differs calls for the "Check the connection" troubleshooting cases.

The second stage follows: test the tunnel with a tool call.